A primary dark green of `#2d4a2b`, a muted green accent of `#7d8471`, a light accent of `#a4ac86`, and `#faf9f6` for both backgrounds and text together form a four-color, earth-toned palette. In that order, the colors are named Forest Green, Sage, Olive and Ivory. The palette belongs to Forest Canopy, a theme in the theme-factory skill that Anthropic publishes in its anthropics/skills repository on GitHub.